**`queued_turn_count` on `SDKResultMessage`**

`queued_turn_count` is an optional number on `SDKResultMessage`, the final result message in the TypeScript Agent SDK. It reports how many of your messages were still waiting at the moment Claude Code produced that result. The count covers messages you sent with `origin: { kind: "human" }`. The field is declared on both the success and the error forms of the result type.

```typescript
if (message.type === "result") {
  console.log(message.queued_turn_count);
}
```